**I run customer success, and I'm assuming the Pendo connector in the Claude marketplace is meant for things like getting ready for a customer call or figuring out why an account left. Have I got that right?**

Yes, both appear among the tasks that the Pendo connector's Claude marketplace listing names. According to the listing, the connector supports real-time product data integration for tasks like customer call preparation, adoption analysis, churn investigation, and support ticket enrichment. Your two cases map to call preparation and churn investigation, churn being the loss of customers. The other two involve studying how a product is being adopted and adding product data to support tickets. The listing introduces these four with "tasks like," so they are examples rather than a closed list.